**Q: Group matching on our Claude apps gateway isn't working, and I can't tell which claims the identity provider sends. Also, if I turn logging down afterwards, do I lose audit events?**

Set the `CLAUDE_GATEWAY_LOG_LEVEL` environment variable to `debug`. At that level the Claude apps gateway also logs the claim names in each id_token, the token your identity provider issues at sign-in. Compare those names with your `groups_claim` setting in the `oidc` section.

```bash
CLAUDE_GATEWAY_LOG_LEVEL=debug claude gateway --config gateway.yaml
```

The variable accepts `debug`, `info`, `warn` or `error`, and `info` is the default. It controls operational log verbosity only. Audit events are always emitted whatever the level, so dropping to `warn` or `error` later doesn't remove them.